Owen, who writes internal scripts for a radio station, has given his clock tool on the Claude API a solid overall explanation. Its one argument, `date_format`, is marked only as a string. Nothing says whether that string should be a word like "short" or a pattern of codes.

Each argument in a tool's `input_schema`, the JSON schema that describes the function's arguments, should carry its own detailed `description` in addition to the tool's overall one. Claude reads the schema as documentation on how to call the tool, so the argument's entry is the place to state what the value means. Owen's Python function uses `strftime`, so he adds this under `properties`:

```python
"date_format": {
    "type": "string",
    "description": "A string specifying the format of the returned datetime. Uses Python's strftime format codes."
}
```